The keep-alive schedule for Claude's 5-minute prompt cache uses a 4-minute interval. The first refresh request goes out within 4 minutes of the moment the previous request started, and another follows every 4 minutes until the next real turn arrives or the session ends. Timing is measured from the request's start, since that is where the cache's 5-minute lifetime begins. A late refresh rescues nothing: after the entry has expired, whichever request comes next, keep-alive or ordinary, writes the prefix again at the cache write price.